Where a Microsoft Foundry model is hosted decides which models are listed for showing status notes between tool calls. Hosted on Anthropic, nine models have the progress updates beta, including Claude Fable 5.2 and Claude Opus 5.6. Only Claude Sonnet 5.5, Claude Sonnet 5.6 and Claude Opus 5.5 have it on Microsoft Foundry (hosted on Azure). In both cases it's a Messages API feature that needs `thinking.display` set to `"updates"` and the beta `thinking-display-updates-2026-08-18`.